Whether material in a matter timeline is privileged is a determination left to counsel, and `[SME VERIFY]` flags mark where that judgment is needed. Two mechanisms support the decision without making it. A gate at Step 0 forces the user to choose a privilege posture, and a `priv` flag on each entry records a first-pass classification. Both mechanisms belong to the /chronology skill of the litigation-legal plugin in Anthropic's GitHub repository anthropics/claude-for-legal, which lists deciding privilege status among the things it does not do.